A consultant is scoping a tool for a pet food company that would manage Claude's configuration across many Slack channels from code. Before quoting the job, he has to confirm that the client can use such an interface at all.

The Claude Tag API is the fit, under two conditions. It is available only to Claude Enterprise organizations, so the client's plan is the first thing to check. It is also a beta feature, and its beta header is:

```text
experimental-claude-tag-2026-10-21
```

The API has six settings: `enabled`, `instructions`, `model`, `environment_id`, `guest_policy` and `reply_mode`. Code isn't the only way to reach them. An organization owner can change the same six in Claude Tag settings, at **Organization settings > Claude Tag** in claude.ai (https://claude.ai/admin-settings/claude-tag). The tool should allow for values that the owner edits there by hand.